Single-organization and parent-organization are the two kinds of coverage for a Compliance Access Key, the Claude Enterprise credential for the Compliance API. The first kind accesses one organization and no other. The second accesses every organization under the tenant's parent organization. Coverage is fixed when the key is created, and the place of creation determines it: the API settings page in claude.ai produces single-organization keys, while a parent-organization key is created at admin.claude.com under Centralized Management.